**Q: We route between Claude Fable 5.2, Claude Opus 5.6, and Claude Sonnet 5.6. Which multiplier do I use for cached tokens?**

You need more than one, because the price of a prompt cache read depends on the Claude model. Each rate is a share of that model's base input price:

- **2.5%:** Claude Fable 5.2, Claude Mythos 5.2, Claude Fable 5.1, and Claude Mythos 5.1
- **5%:** Claude Opus 5.6, Claude Opus 5.5, Claude Sonnet 5.6, and Claude Sonnet 5.5
- **10%:** the default outside those exceptions

Applied to your three models, Fable 5.2 reads work out to 2.5% of $8, or $0.20 per million tokens. Opus 5.6 reads are 5% of $4, also $0.20, and Sonnet 5.6 reads are 5% of $2, which is $0.10.